# Migration checklist: hosted Managed Agents to a self-hosted server

An application built on Anthropic's hosted Managed Agents service keeps the same API when it moves to a self-hosted Claude Managed Agents server. Several features still need a server setting or a code change. Go through these questions before the move.

**Does an agent connect to an MCP server?** Add that MCP server's host to your server's allowlist for MCP servers. If the connection uses OAuth credentials, add the token endpoint's host as well.

**Does an agent work in a Git repository?** Allow the Git host in your server's settings. An agent modeled on the example in the hosted Accessing GitHub guide has a second requirement: `api.githubcopilot.com` must be on the allowlist for MCP servers.

**Does an agent use skills?** The prebuilt skills in the hosted Skills guide's examples aren't available, so upload custom skills in their place. Keep each skill's files in one top-level folder, as in `my-skill/SKILL.md`.

**Does an agent hand work to other agents?** In multiagent orchestration, your server's settings can limit dynamic workflows or turn them off. Check those settings before you depend on the feature.

**Does the application define outcomes?** An outcome has a grader check the agent's work against a rubric. Self-hosted servers don't offer outcomes, and a `user.define_outcome` event gets a `400` error. Describe the task in a `user.message` event:

```python
{
    "type": "user.message",
    "content": [
        {"type": "text", "text": "Fix the failing test and explain the cause."}
    ],
}
```

The MCP, Git, and workflow items live in the server's configuration. The skills and outcomes items are changes to what your application uploads and sends.